Seeing `kms:Decrypt` granted to outside roles, a platform engineer at a solar-panel installer pauses. The installer holds the bucket for a Claude-based quote generator, and the engineer asks whether those roles could call the key directly.

The Enterprise Frontier Safeguards (EFS) CloudFormation template for a customer-held Amazon S3 bucket attaches a condition to that grant. The verify, transcripts and review roles each carry the same statement:

```yaml
- Sid: EncryptAndDecryptThroughS3
  Effect: Allow
  Action: ["kms:GenerateDataKey", "kms:Decrypt"]
  Resource: {"Fn::GetAtt": [RetentionKey, Arn]}
  Condition:
    StringEquals:
      kms:ViaService: {"Fn::Sub": "s3.${AWS::Region}.${AWS::URLSuffix}"}
```

`RetentionKey` is the KMS key that encrypts the bucket. Because of `kms:ViaService`, the three roles can generate data keys and decrypt only when the request passes through S3 in the stack's region. The verify role has one further KMS permission, `kms:DescribeKey`, in a separate statement without that condition.